**I've got a custom tool next to Claude's browser toolset, and it sometimes opens a page. May its result carry a `browser_state` block?**

It may not. The `browser_state` content block, which reports open tabs for the browser use tool (`browser_toolset_20260801`), belongs only on results that answer a call to one of the browser's member tools, such as `navigate` or `list_tabs`. A custom tool's result doesn't qualify, even if the tool affected the browser.

Two more placement rules apply on the Claude API. A single `tool_result` holds the block at most once, and a result marked `is_error: true` never holds it. When there is no tab state to report, leave the block out; omission is how you express that.